Gudrun manages data operations at an engineering consultancy on Claude Enterprise. She wants one bulk copy of her organization's Claude data, and a colleague has suggested assembling it by retrieving conversations one at a time from the record that the security team reviews.

A full data export is the better match. In Claude Enterprise, full data exports exist for pulling an organization's data wholesale. They are a separate capability from the Compliance API, the content-carrying record of activity feed events, chat data, and file content that suits case-by-case review. The two are easy to confuse, so Gudrun sorts requests by their shape: looking into a particular conversation points to the Compliance API, and taking everything at once points to a full data export. Exports are a Primary Owner capability, so she sends her request to the Primary Owner.